VPC-not-found errors during a CDK infrastructure deploy of the Long-Horizon Coding Agent demo turned out to mean that the stack was heading for the wrong AWS region. According to the project's `LEARNINGS.md`, CDK had taken its region from the shell, where `AWS_REGION` was exported with a value other than the target. Clearing the variable first avoids the problem:

```bash
unset AWS_REGION
```

Overriding it on the command line also works, with `<REGION>` standing for the intended region such as `us-east-1`:

```bash
make deploy-infra AWS_REGION=<REGION>
```